**Q: Curious about the plumbing: when my Swift app asks Claude something through `LanguageModelSession`, can Apple read the text?**

Apple sees neither the prompts nor the responses. `LanguageModelSession` belongs to Apple's Foundation Models framework, but when you back it with Claude for Foundation Models (Anthropic's beta Swift package), the request travels from your app directly to the Claude API. Apple has no place in that request path. The framework gives you the programming interface, and the default destination for the traffic is `https://api.anthropic.com`. Usage is billed to your Anthropic account at standard API pricing. If you choose to route requests through a proxy on your own back end, that proxy is yours to run.